**Which usage is shared and which is not**

Suppose an organization on Anthropic's commercial products uses the Claude apps, makes Claude API calls for an unrelated project, and also runs Claude Code on the first-party Claude API. If it opts in to sharing coding sessions with Anthropic, the app usage and the unrelated API calls stay outside the sharing. Just the input and output tokens of Claude Code from the first-party Claude API are provided. That boundary defines the scope of Anthropic's optional Development Partner Program.